**A file from turn 1 still matters on turn 30**

Consider an agent that shows Claude a file in its first request and then sends only new messages for 29 more turns, with the server rebuilding the conversation each time. The stored conversation merely points to that file, so the file needs to remain available until the agent stops continuing the conversation. This by-reference handling applies to all files in Claude API message threads, the beta feature behind the `thread` parameter.